**Q: My request with `tool_choice={"type": "any"}` ran fine on Haiku 5.5. I switched the model to Sonnet 5.5 and now I get a 400. Did I break something?**

The model switch explains it. Forced tool choice in the Claude API, meaning a `tool_choice` of `{"type": "tool"}` (always use one particular tool) or `{"type": "any"}` (use one of the provided tools), is accepted on Claude Haiku 5.5 (`claude-haiku-5-5`). Claude Sonnet 5.5 rejects it with a 400 error, and so do Claude Opus 5.5 and Claude Fable 5.1.

To stay on one of those three models, use `tool_choice: {"type": "auto"}` with an explicit instruction naming the tool, add `"strict": true` to the tool definition, or use structured outputs (`output_config.format`).